Elena administers Claude Code for an engineering department. She has noticed developers starting sessions with plugins pulled from personal folders and download links, never installed, and she wants to close that route for the organization.

The managed setting `disableSideloadFlags` does this. With it, an administrator can make Claude Code reject the two flags that load a plugin for one session without installing it: `--plugin-dir`, which takes a local directory or `.zip` archive, and `--plugin-url`, which fetches a `.zip` archive from a URL. The setting also rejects folders named in the `CLAUDE_CODE_PLUGIN_DIRS` variable.

Elena should tell her developers what they will see. Claude Code prints that the flag is disabled by the organization's managed settings, then exits with code `1` without starting. A script that passes either flag will fail at launch.